**My plugin upload got a 400 saying the files are "too repetitive." It's way under 200 MB. What gives?**

You hit a ratio check, which is separate from the size limit. In the Plugins API for Claude Enterprise organizations, the content scan refuses a version whose files together unpack to more than 50 times the size of the archive that Anthropic stores for it. Anthropic can change that limit. While content scanning is on, uploading such files returns `400`, and the `message` says that the files are too repetitive.

Look for a file full of repeated content, often a log or a data file that got bundled with the plugin. Remove it or shorten it, then upload again.